Diego's warehouse agent calls a stock-lookup function that his own client executes. His client answers only after the session goes quiet, and some lookups sit unanswered for a long time.

In Managed Agents sessions on Amazon Bedrock (beta), such a function is a custom tool, and each call arrives as an `agent.custom_tool_use` event. When the event carries `evaluated_permission`, the client acts as soon as it arrives:

- On `allow`, it runs the tool and sends `user.custom_tool_result`.
- On `ask`, it sends `user.tool_confirmation`.
- On `deny`, it does not run the tool.

Waiting for `session.status_idle` is Diego's bug. The session stays `running` while it has other work, so an idle event for the call can come much later, or never. Events without `evaluated_permission` follow a different rule: the tool runs only once `session.status_idle` lists the event's id in `stop_reason.event_ids`.